Assembling an inference or resource request for Claude Platform on AWS takes a Claude API path of the form `/v1/{endpoint}`, a regional host and a workspace header. The header is `anthropic-workspace-id`, and code ported from Amazon Bedrock won't have it, since it doesn't apply on `bedrock-mantle` or `bedrock-runtime`. The host is `aws-external-anthropic.{region}.api.aws`, with your AWS region in place of `{region}`. When the request is signed with SigV4, the service name to sign with is `aws-external-anthropic`.